A nightly job that tags photos for a real-estate listing site began failing soon after an engineer moved to another team. The job called the Claude API with her personal key, and she had been removed from the workspace, the area of the Claude Platform organization where the project runs.

A personal key stops working in a workspace shortly after its user is removed from that workspace. The job therefore depended on one person's membership.

A service account key suits the job better. Service accounts can be assigned to a workspace just as members can, and a service account key keeps working even if the user who created it is removed. The removal rule applies to the service account itself: taking it out of the workspace stops its key there shortly afterward. The team should run the job on such a key and keep the service account assigned.